**Decision guide: which Risotto plugin tool fits the task?**

Risotto's plugin, found in the Claude marketplace at claude.com/marketplace/plugins/risotto, lets a user run Risotto tools and search tickets and knowledge from Claude. The questions below sort its ticket, lookup and runbook tools by the thing being worked on.

**Is the task about a ticket?**
- To view tickets, choose `list_tickets` for many or `get_ticket` for one.
- To open or edit a ticket, choose `create_ticket` or `update_ticket`.
- To finish a ticket or pass it upward, choose `resolve_ticket` or `escalate_ticket`.
- For the comments on a ticket, `list_ticket_comments` reads them and `add_comment` adds one.

**Is it a search for information?** The knowledge base has a single tool, `search_knowledge`.

**Is it about a person or a department?** Users are looked up with `find_users` and `get_user_profile`. Departments are covered by `list_departments`.

**Does it concern a runbook?** Eight tools apply:
- `list_runbooks` and `get_runbook` for viewing,
- `create_runbook` and `duplicate_runbook` for making a new one or a copy,
- `update_runbook` and `delete_runbook` for changing or removing one,
- `list_runbook_revisions` and `list_ticket_runbook_history` for revisions and history.

One difference between the groups is worth remembering when choosing. The runbook tools include both a delete tool and a duplicate tool, while the listed ticket tools include neither.